**`allowedEgressHosts` on devices with only a local configuration file in Claude Desktop on 3P**

`allowedEgressHosts` left unset, or holding only entries for Web Fetch alone or for Code sessions alone, lets users add a marketplace from any public HTTPS address in Claude Desktop on third-party (3P) 20.24353.0 or later, on a device whose only configuration is the local configuration file. A file copied by script counts. The app then allows the marketplace's host, the public hosts it names for plugins, and `registry.npmjs.org`, only for the commands that fetch the marketplace and its plugins. Setting the key to `[]` closes these hosts and also limits Code sessions. Setting `userPluginMarketplacesEnabled` to `false` stops users adding marketplaces.